Most turns in a travel-planning chat are simple, such as confirming dates. Occasionally a user asks for a three-country itinerary that needs much more thought. The developer, who uses Claude Sonnet 5.6, has been starting a fresh conversation whenever a hard question arrives, just to make the model work harder.

How much Claude Sonnet 5.6 thinks is influenced by its effort level, set with `output_config.effort` and defaulting to `medium`. To change that level partway through a conversation, use per-message effort. With it, the chat can stay one conversation and shift to a higher level for the itinerary.

Per-message effort is in beta and available on supported platforms, so confirm that the app's platform is one of them. Choose the levels by comparing quality and cost on real travel requests, since a level may yield a different amount of thinking than on other models.